One feature of a newsroom tool, live captions that Claude writes for photo galleries, does extra work on every piece of text it receives. The developer wants that work on a small pool of four threads, while the tool's other Claude features keep their current behavior.

With the Anthropic Java SDK, async streaming runs by default on a dedicated cached thread pool, an `Executor` that each client has for itself, so the calling thread is not blocked. To move a single stream elsewhere, give `subscribe()` an executor as its second argument:

```java
import java.util.concurrent.Executor;
import java.util.concurrent.Executors;

Executor captionExecutor = Executors.newFixedThreadPool(4);

client.async().messages().createStreaming(params).subscribe(
    chunk -> System.out.println(chunk), captionExecutor
);
```

`params` holds the caption request as a `MessageCreateParams`. The argument applies to that one stream. A client-wide change goes through the builder's `streamHandlerExecutor` method instead.